A founder of a two-person design studio registered in Estonia has reached the end of the financial year. He has to assemble twelve months of accounts and then prepare the yearly report for the business register, and he would like to be walked through the work.

The Arfiti Estonia plugin, listed in the Claude plugin marketplace as the Estonia country pack for the Arfiti ERP, speaks to both needs. According to its listing, it offers "a guided build of a full year's books", which fits the first task. The listing also says it covers "the annual report with XBRL for the e-Business Register", which fits the second. XBRL is a structured format for business reports, and the e-Business Register is the Estonian register the report is prepared for. The pack is made for the Arfiti ERP.